REVIEW.md, which directs code review in anthropics/anthropic-sdk-ruby (the Anthropic SDK for Ruby), asks reviewers to look for missing tests and partial fixes. A behavior change is reported as Important if no test fails before the change and passes after it. A fix is reported as Important if it was made to one copy of logic that exists more than once.